**Q: Claude is viewing and editing files through `text_editor_code_execution`. What should I expect in the response for those operations?**

Look for a `text_editor_code_execution_tool_result` block in the `content` array of the Claude Messages API response. The block has a `tool_use_id` string, and its `content` field is one of four types:

- `text_editor_code_execution_tool_result_error`
- `text_editor_code_execution_view_result`
- `text_editor_code_execution_create_result`
- `text_editor_code_execution_str_replace_result`

One of these is the error shape, and the other three are the view, create, and string-replace results. Each has a different set of fields: for example, the view result has `file_type`, while the create result has only `is_file_update` besides its `type`. Inspect `content.type` first, then read the fields that belong to that shape.